**`container` in a Resumable Messages turn**

`container` is a field that a Claude API response may return during a turn. With Resumable Messages, the beta feature that continues a paused turn in a later request, its presence adds a requirement to resuming. If a response of the turn returned a `container`, the resuming request must send the container ID as well as the token in `resumption.token`.